One retry is all that a marine biology lab's sensor-processing script allows when Claude's work is paused, and the larger datasets get paused a second time.

A bounded loop suits this case. In the Claude Messages API, `pause_turn` is the stop reason for a long-running Agent Skill operation that the API paused. The Python SDK pattern caps the attempts, exits on any other stop reason, and otherwise resends the response. Here `response` is the first reply, and `skills` is the list sent in that first request's `container`:

```python
max_retries = 10
for _ in range(max_retries):
    if response.stop_reason != "pause_turn":
        break
    messages.append({"role": "assistant", "content": response.content})
    response = client.messages.create(
        model="claude-opus-5-6",
        max_tokens=4096,
        container={"id": response.container.id, "skills": skills},
        messages=messages,
        tools=[{"type": "code_execution_20250825", "name": "code_execution"}],
    )
```

Every pass sends the same code execution tool and the container ID. Dropping the ID moves the request to a new container and loses the turn's earlier files.